Six `IMeetingShareCtrlEvent` callbacks are overridden in the Zoom plugin's screen share capture example for the Meeting SDK on Windows (partner-built, in Anthropic's knowledge-work-plugins repository). Status changes arrive at `onSharingStatus(SharingStatus, unsigned int userId)` and the share lock state at `onLockShareStatus(bool bLocked)`. Content changes go to `onShareContentNotification(ShareInfo*)`. The switch from multi-share to single-share uses `onMultiShareSwitchToSingleShareNeedConfirm(IShareSwitchMultiToSingleConfirmHandler*)`. Setting changes reach `onShareSettingTypeChangedNotification(ShareSettingType)`, and the end of a shared video triggers `onSharedVideoEnded()`.

```cpp
void MeetingShareCtrlEventListener::onSharedVideoEnded() {
    std::cout << "Shared video ended" << std::endl;
}
```

The class that holds all six overrides is `MeetingShareCtrlEventListener`.